The MyChatBot connector for Claude offers two safeguards for changing a business's AI sales agent. The user can rehearse changes in a private test chat. The user also approves every change to the agent's instructions on a before/after card, and this approval happens before a customer ever sees the change, as MyChatBot's marketplace listing describes it.